Which parts of a setup can be reused when checking the Access Transparency transparency logs (beta, Compliance API) of several enrolled child organizations? The credential can: a single parent-organization key reads any enrolled child's log when `organization_id` is passed. The run cannot, because each child has its own log, origin string and saved checkpoint, and is verified separately. What each run records and picks up again later also stays separate per child, and that per-child record is the verification state.